Plugin customization still needs an organization's tool names and values even when there is nothing to search. If no knowledge MCPs, the MCP connections used for automatic discovery of that context, have been configured, Claude is told to skip discovery and ask the user about every category through AskUserQuestion. The instruction stands under "When Knowledge MCPs Are Unavailable" in `search-strategies.md`, a reference of the cowork-plugin-customizer skill in Anthropic's knowledge-work-plugins repository.